**`https://api.anthropic.com` in hosted cURL samples**

`https://api.anthropic.com` is the address written into the cURL examples of the hosted Managed Agents guides. To aim such an example at a self-hosted Claude Managed Agents server, put `$ANTHROPIC_BASE_URL` in its place. SDK and `ant` CLI examples carry no such edit: they reach your server once you run them in the terminal where the address and the server API key are exported. For the quickstart stack, run this from the directory that holds `.env`:

```bash
export ANTHROPIC_BASE_URL=http://127.0.0.1:8400
export ANTHROPIC_API_KEY=$(grep '^CMA_SERVER__API_KEY=' .env | cut -d= -f2)
```